Halfway through the quarter, a product manager for a warehouse scheduling tool learns that a large customer request has jumped ahead of other work. Her plan for the coming months has to be reordered, and her company expects plans to be tied to its objectives and key results.

In Claude's Product Management plugin, found in the claude.com marketplace, the command for this is `/roadmap-update`. It is used both to plan a roadmap and to reprioritize one, which fits a mid-quarter reshuffle. The plugin's listing names three supported formats: Now/Next/Later, quarterly themes, and OKR-aligned formats, where OKR stands for objectives and key results. Because her company organizes around those objectives, the OKR-aligned format suits her case, while a team that sorts work by what comes now, next, and later could use Now/Next/Later instead.